**The middleware chain of Claude Code mod hooks**

The middleware chain links every hook that Claude Code mods register on the same event. A hook is a function Claude Code runs when a named event happens, and it receives the next handler as `next`. Calling `next` in one mod runs the following mod's hook, and the final `next` reaches Claude Code's own behavior. The first mod sits outermost: the event reaches it before any other mod, the result reaches it after all of them, and it decides whether the others run at all. No later mod can keep an earlier one from seeing an event.